# Ticket triage guide: which part of our system has to act?

Support engineers use this guide for tickets about our Claude Managed Agents sessions with async tools (beta, header `managed-agents-2026-04-01`). Each entry starts from what the reporter saw.

**"My message got a 403."** Ask which credential made the request. If Anthropic issued it to the agent's environment, or it is limited to one session, the API rejects `user.message` events sent with it. The status can also be 400, so ask the same question for that code. Route the ticket to the application team, since the message has to be sent from the application.

**"The session stopped accepting messages, status 400."** One thing to check is whether the session reached its budget. If it did, whoever owns spending for that workload raises the budget or removes it, and the message can be sent after that.

**"A call failed, but our code never returned an error."** Three origins are possible: the server closed the call (an interrupt is one trigger), the call was denied, or it was a built-in or MCP call that failed. Ask whether the work behind the call is allowed to keep going. If not, the team that owns that code stops it there.

**"New sessions fail with `is not available for this session`."** This 400 means Anthropic doesn't offer async tools to us or for that session's configuration, or has stopped offering them. Omit `async_tools` to unblock the reporter, or contact Anthropic support. If the offer was withdrawn for new sessions, tell the reporter that sessions created earlier retain async tools.